Delete a Telemetry Destination, a beta organization endpoint, is called on Claude Platform on AWS with a request signed by AWS SigV4. The curl command targets the regional host `aws-external-anthropic.$AWS_REGION.api.aws`, signs with an AWS access key and secret key, and adds a session token header and an `anthropic-workspace-id` header. The deleted destination can't be restored.

```bash
curl https://aws-external-anthropic.$AWS_REGION.api.aws/v1/organizations/telemetry_destinations/$DESTINATION_ID \
    -X DELETE \
    -H 'anthropic-version: 2026-10-21' \
    --aws-sigv4 "aws:amz:$AWS_REGION:aws-external-anthropic" \
    --user "$AWS_ACCESS_KEY_ID:$AWS_SECRET_ACCESS_KEY" \
    -H "x-amz-security-token: $AWS_SESSION_TOKEN" \
    -H "anthropic-workspace-id: $ANTHROPIC_AWS_WORKSPACE_ID"
```